A review of outbound traffic in self-hosted Claude Managed Agents that stops at the server's destinations can miss one more source of connections. A component that you may or may not run contacts its own set of hosts, which you list, and each of those hosts receives the credential values stored for it. This component is the egress gateway.